The upload half of a board-meeting prep tool is finished: the agenda packet PDF is stored with the Claude Files API, and the Python variable `uploaded` holds the result. What remains is asking Claude a question about the packet and printing the reply.

An uploaded PDF or text document enters a request as a `document` content block whose `source` has type `file` and carries the `file_id`. It sits in the user message's `content` list next to a `text` block holding the question.

```python
response = client.messages.create(
    model="claude-opus-5-6",
    max_tokens=16000,
    messages=[{
        "role": "user",
        "content": [
            {"type": "text", "text": "Which items need a vote?"},
            {"type": "document",
             "source": {"type": "file", "file_id": uploaded.id}},
        ],
    }],
)
for block in response.content:
    if block.type == "text":
        print(block.text)
```

The response's `content` is a list of blocks, so the loop reads the answer from those whose `type` is `"text"`.